The personal learning context document is something learners create in Claude Academy's AI Fluency for Students course. It is a reusable record of their learning context and goals, and it guides future collaborations with AI. The exercise carries a warning: always be careful when sharing information with an AI or any computer system, and protect both your own privacy and the privacy of others.